**I want to track how many people have imported their claude.ai history, but no import events are showing up in our collector. What am I missing?**

Check the log level. In Claude Desktop on 3P (third-party provider) telemetry, `desktop_claude_ai_import` is logged for each claude.ai history import. It's an info-level event, so you receive it only when `otlpDesktopLogLevel` is set to `info`.

Don't treat the event total as a head count. A user can import more than once, so count distinct users. For each migration wave, track that number alongside how many users have installed the app, signed in, and are still active in week two.